**Capture code as diff number one**

Capture code, meaning logic that records the exact request bodies an application sends to the Claude API, is the first change in a preserved-thinking migration whenever the application lacks it. Such a migration finds and fixes history edits that invalidate `thinking` blocks on models like Claude Fable 5.1, Opus 5.5 and Claude Haiku 5.5. The recorded bodies are the measurement channel for all later work, including diffing consecutive requests and replaying conversations.